**Decision guide: which ip-legal setting changes which output**

Users of ip-legal, the IP Counsel plugin in Anthropic's claude-for-legal repository, adjust their practice profile with `/ip-legal:customize`. The skill tells Claude to explain the downstream effect of a change before writing it. This guide matches goals to profile groups.

**If ambiguous cases should start with a softer letter,** choose Enforcement posture. That group covers when to send a cease-and-desist letter (C&D) versus a cure letter versus a suit, along with escalation triggers by infringement type. In the skill's example, moving from aggressive to middle makes `/cease-desist` offer cure-letter drafts as a first option for ambiguous cases instead of going straight to a C&D. One combination draws a warning: the skill tells Claude to flag an aggressive posture paired with "all C&Ds go to outside counsel" as internally inconsistent.

**If the concern is marketplace takedowns, domain squatters or parody / fair use calls,** choose Brand protection, which sets the enforcement posture on those matters.

**If a license should block a release,** choose OSS review, the open source group holding license tier policies, ship-blocker licenses and the review cadence for new dependencies. Adding a ship-blocker license makes `/oss-review` fail reviews that include it rather than warn.

**If search vendors, clearance confidence thresholds or the format of a freedom-to-operate opinion need updating,** choose Clearance and FTO.

**If another trademark class needs watching,** add a watch class. `/portfolio` will include the class in watch reports, and `/infringement-triage` will route findings for that class accordingly. A related inconsistency that Claude is told to flag is a trademark watch service configured while trademark is out of scope.